**What caps should I design around in Zoom Team Chat? I'm thinking of text size, uploads and channel sizes.**

Four limits are listed by the build-zoom-team-chat-app skill in the Zoom plugin, which is published in Anthropic's knowledge-work-plugins repository:

| Limit | Value |
|---|---|
| Message length | 4,096 characters |
| File size | 512 MB |
| Members per channel | 10,000 |
| Channels per user | 500 |

Put in terms of your design, one message holds up to 4,096 characters and one file can be up to 512 MB. A single channel takes as many as 10,000 members, and a single user can have 500 channels. The message limit appears again in the skill's security advice, which says to limit messages to 4096 characters.